Building a complete test environment for the Compliance API splits the work between Anthropic and the customer. The Claude Enterprise sandbox organization is provisioned by contacting an Anthropic representative. The customer creates the Claude Console organization independently at `platform.claude.com`, and the email address has to be the same one. The Enterprise organization's primary owner then joins the two under a shared parent in claude.ai by going to **Organization settings**, opening Organization and access, and using **Merge organizations**.